# Catching Claude API errors in TypeScript

The Claude API's TypeScript SDK, `@anthropic-ai/sdk`, reports failed requests through typed exception classes. A program identifies what went wrong by testing the caught value with `instanceof`. It should never inspect the wording of `error.message` to work out the kind of failure. The message is for logging, and the class is for branching.

Four classes appear in a typical handler. `Anthropic.BadRequestError` signals a bad request. `Anthropic.AuthenticationError` covers cases such as an invalid API key. `Anthropic.RateLimitError` means the caller has been rate limited and should retry later. `Anthropic.APIError` is the general class.

These classes form a hierarchy. Every specific class extends `Anthropic.APIError`, which carries a typed `status` field. A rate limit error is therefore also an `APIError`, and an `instanceof Anthropic.APIError` test succeeds for it. The order of the branches follows from this: the most specific checks come first and the base class comes last.

```typescript
import Anthropic from "@anthropic-ai/sdk";

const client = new Anthropic();

try {
  const response = await client.messages.create({
    model: "claude-opus-5-6",
    max_tokens: 16000,
    messages: [{ role: "user", content: "What is the capital of France?" }],
  });
} catch (error) {
  if (error instanceof Anthropic.BadRequestError) {
    console.error("Bad request:", error.message);
  } else if (error instanceof Anthropic.AuthenticationError) {
    console.error("Invalid API key");
  } else if (error instanceof Anthropic.RateLimitError) {
    console.error("Rate limited - retry later");
  } else if (error instanceof Anthropic.APIError) {
    console.error(`API error ${error.status}:`, error.message);
  }
}
```

The final branch handles any API error that the three earlier branches did not claim, and it prints the `status` value beside the message.